**Telling agent actions apart from user actions**

Investigators need to see whether an agent or a person took a given action, and they need to see it in the system they already use for investigations, the SIEM (security information and event management system). A vendor dashboard that someone has to go and visit does not meet this need. The vendor should instead deliver agent activity as a stream, over OpenTelemetry, that the organization can direct to its own destination. This is the telemetry requirement that Anthropic's Deputy CISO, Jason Clinton, sets out in his CISO guide to agentic AI.